The internal help contact for a Claude Team or Enterprise organization is not shown in the Claude mobile apps. This contact is the person or team inside the organization whom members reach about access, seats, and features the organization manages. Outside the mobile apps, members find it in Settings > Account under "Your organization's help contact."